**When Claude Code reads `AGENTS.md` by default**

`AGENTS.md`, an instruction file used by other coding agents, is handled by Claude Code according to what else the repository contains:

| Repository contents | What is read by default |
| :- | :- |
| `AGENTS.md`, with no `CLAUDE.md` or `CLAUDE.local.md` in the working directory or above it | `AGENTS.md` |
| `AGENTS.md` plus a `CLAUDE.md` or `CLAUDE.local.md` in the working directory or above it | The `CLAUDE.md` files only |
| A `CLAUDE.md` that imports `AGENTS.md` | `CLAUDE.md`, with `AGENTS.md` included through the import |

Reading the file directly needs v2.1.277 or later and is unavailable in some sessions.